**Q: When testing a manual control, a signature on the document is the whole test, isn't it?**

No, evidence of review is only one of five key attributes. The audit-support skill in Anthropic's finance plugin lists these questions for a manual control, meaning one performed by people using judgment:

1. Did the right person, with proper authority, perform the control?
2. Was it performed within the required timeframe?
3. Is there evidence of the review, such as a signature, initials, an email or a system log?
4. Did the reviewer have sufficient information to perform an effective review?
5. Were exceptions identified and appropriately addressed?

A signature can answer the third question, and the other four still need testing.